Late 2025, when a new generation of models arrived, marked the point up to which many engineers in one platform organization doubted that agentic engineering offered a competitive edge. The organization belongs to Delivery Hero, as a Claude customer case study recounts. Before then, from mid-2024 onward, the company had let separate teams pilot separate AI tools. Those pilots looked promising, yet because they were decentralized, Delivery Hero found consistent measurement of success difficult and could not easily drive adoption at scale.